**Comparison: how tinyshop's rules treat failure in four places**

The `RULES.md` file of tinyshop, a made-up shop service kept as sample data in Anthropic's claude-cookbooks repository under `managed_agents/example_data/pr_review/tinyshop`, prescribes different responses to failure depending on where it happens.

*Inside a transaction, undo everything.* Work done inside `Store.transaction()` is all or nothing. When it fails, every table must be as it was before. The metrics counters are the one exception.

*In an import or a shipping batch, report and continue.* An import never stops on a bad row, and it never takes part of one. It reports the line number and the reason, then carries on. A row with too few fields or too many fields counts as bad. Shipping a batch follows a similar pattern: an unknown order id never fails the batch, and the id is reported.

*Among event handlers, isolate the fault.* Handlers are the parts subscribed to receive published events. One failing handler never stops the others, and every handler that is subscribed at the moment an event is published gets that event exactly once.

*At the API, answer with a specific code.* Rule 28 assigns a status code to each kind of refusal:

| Situation | Status code |
|---|---|
| Bad input | 400 |
| Forbidden action | 403 |
| Unknown id | 404 |
| Missing stock | 409 |

None of these four cases may ever answer 500.

An unknown id therefore appears in two rules. The API rule maps it to 404, while the shipping rule says that an unknown order id within a batch is reported and does not fail the batch.